An administrator is setting up an internal Model Context Protocol (MCP) server and wants only signed-in staff to reach it from their MCP clients. He has heard that a server can send users to a browser link and wonders whether that can serve as the login gate.

It is the wrong tool. The browser link is URL mode elicitation, and MCP proposal SEP-1036 (2025-07-22) describes it as fundamentally different from MCP authorization. Authorizing the MCP client's access to the MCP server is handled directly by MCP authorization, so that is what his login gate needs. URL mode elicitation applies when the server itself must obtain sensitive information or third-party authorization on behalf of the user, for example an API key or access to an outside service. SEP-1036 is preserved as a historical design record, and the current MCP specification holds the authoritative requirements.